Switching a request from Claude Sonnet 5.5 to Claude Opus 5.5 without stating a level changes more than the model: the request moves from `high` to `medium`. Going the other way moves it from `medium` up to `high`. A developer comparing the cost or quality of these two models on the Claude Platform should account for that, because the setting involved trades spend for intelligence. It is called effort, and each of the two models has its own default.